**Telling custom subagent types apart in a status line script**

Suppose a Claude Code user has defined several custom subagent types and wants a status line script to treat each one differently. The script needs something in its input that separates the types. Version 2.1.293, released on October 7, 2026, supplied that by extending the `subagentStatusLine` payload with one more field, named `agentType`.